**What `allowManagedModsOnly` leaves alone**

`allowManagedModsOnly` is the Claude Code managed settings option that refuses user-installed mods, the plugins that run code inside Claude Code. It doesn't affect users' hooks in settings files, hooks in a plugin's `hooks/hooks.json`, status lines, or `/goal`. Mods that ship built into Claude Code, such as `AGENTS.md` support, also keep running under the option, and each of them has its own switch.